"How the Claude Code team uses Artifacts," an article by Kevin Martin dated December 16, 2026, gives one piece of advice for the end of an ephemeral artifact's life: check whether the prompt or the layout is worth keeping before letting the artifact go. An artifact is anything Claude makes for a user, such as a document, dashboard, prototype or small interactive tool. Ephemeral ones are useful for a short period and are not maintained. Martin notes that several of the team's artifacts had a limited shelf life, but the team kept parts of them to reuse in the future.